**Q: Our admin is about to shorten the workspace's list of allowed inference regions. I figure existing Claude Managed Agents sessions get grandfathered in and finish normally?**

They don't. An agent's `inference_geo` pin, the `model` setting that fixes where its model requests run (beta header `managed-agents-2026-04-01`), is enforced strictly. If a workspace admin narrows `allowed_inference_geos` so that the agent's geography is no longer allowed, two things follow:

- New sessions from that agent are rejected.
- A session that is already running refuses its next turn.

The strictness is intended. Workspaces rely on the check for data residency, so it holds even against a policy change in the middle of a session. An agent pinned to `"global"`, for example, stops serving turns once the list allows only `"us"`.